**Q: After my Python script ends, I keep finding leftover `claude` processes on the machine. It uses an older Agent SDK release. Is this something I have to clean up myself, or has it been dealt with?**

It was addressed in version 0.1.74 of the Claude Agent SDK for Python. The `claude` processes you see are CLI subprocesses of your script. That release registered an atexit handler that terminates live CLI subprocesses when the parent process exits, which prevents orphaned `claude` processes from leaking.

Check your installed version. If it is earlier than 0.1.74, upgrading gives you the handler, since the SDK registers it itself.